**Q: Suppose we negotiate 15% off for Claude in Microsoft Foundry. Should I change the CCU price in my spreadsheet to $0.0085?**

Leave it at $0.01. The price of a Claude Consumption Unit (CCU) is fixed at $0.01 USD, and a discount changes the quantity. It is applied at the token-to-CCU conversion, so fewer CCUs get metered. Claude Platform on AWS works the same way.

With your hypothetical 15%, usage worth $200 at standard rates becomes $170, which is metered as 17,000 CCUs instead of 20,000. Every 100 CCUs represent $1.00 USD of fees owed after discounts, calculated at the prices in the API section of the Claude pricing page (claude.com/pricing#api).